**Why `tool_name` reads `"mcp_tool"`**

A `claude_code.tool_decision` OpenTelemetry event from Claude Code may show the literal `"mcp_tool"` as its `tool_name`. That happens for user-configured MCP servers whose `tool_source` is `"mcp"`, and setting `OTEL_LOG_TOOL_DETAILS=1` adds `mcp_server_name` and `mcp_tool_name` to `tool_parameters` for them. One group of tools reports those two names without the variable: tools from servers that Claude Desktop provides in-process during a session it owns. Their `tool_source` is `"sdk_host_builtin_mcp"`.